**My understanding is that the dati-dello-studio skill in the Plintify plugin is about reading our firm's data once Plintify is connected to Claude. Correct?**

Correct. The `dati-dello-studio` skill explains how to read a firm's data (i dati dello studio) when Plintify is connected to Claude. Plintify's listing in the Claude marketplace names tools such as `elenca_documenti`, `cerca_nei_documenti` and `leggi_documento`, whose Italian names mean list documents, search in documents and read document. It also names `elenca_fonti_di_prezzo` and `cerca_voci_di_prezzo`, meaning list price sources and search price items. These are given as examples of the tools available. Plintify is a plugin for Italian construction documentation.